**The "avoid time-sensitive information" guideline for Agent Skills**

"Avoid time-sensitive information" is a content guideline for authoring Agent Skills, the `SKILL.md`-based instructions that Claude reads on Claude Platform. It means leaving out anything that will become outdated. A typical violation makes an instruction depend on the calendar:

```markdown
If you're doing this before August 2025, use the old API.
After August 2025, use the new API.
```

Text like this will become wrong, so it does not belong in a Skill. The better form states the current method plainly and keeps legacy details in a separate "Old patterns" section.